Turning down a spend limit increase request that is still pending is done in the Claude API with a POST to that request's `deny` path. The ID of the request fills the placeholder:

```
POST /v1/organizations/spend_limit_increase_requests/{spend_limit_increase_request_id}/deny
```

In the organization section of the Claude API reference, this call carries the name Deny Spend Limit Increase Request.